An informatics lead at a health system is weighing a new note-extraction approach. Her team already knows several clinical text tools, and she asks whether this one describes findings in a familiar form or in a scheme of its own.

The clinical-note-extract skill, in the healthcare plugin of Anthropic's anthropics/healthcare repository, records each finding on three independent axes: `presence` (`present`, `absent`, `possible`), `temporality` (`current`, `historical`, `hypothetical`) and `experiencer` (`patient`, `family_member`, `other`). According to the skill's assertion-classes reference, this three-axis model is the output shape used by cTAKES, MedSpaCy, Amazon Comprehend Medical and Google Healthcare NLP. The same reference identifies it as the ConText orthogonal-axes model as operationalized in the ShARe/SHARPn schema. By that account, the answer to her question is that the shape is shared with those four tools.